**List External Keys and Get External Key (Claude API)**

List External Keys and Get External Key are the two GET operations among the Claude API's External Keys endpoints. List External Keys lists the external key configs in the caller's organization. Get External Key retrieves a single config from that organization, identified by its ID in the path.

```
GET /v1/organizations/external_keys
GET /v1/organizations/external_keys/{external_key_id}
```

The first line is the list operation and the second is the single-config lookup.